Five steps lead from raw portfolio materials to a one-page output for an operating partner: connecting to the portfolio data, scanning each company, ranking opportunities across the whole portfolio, finding the replays (one successful play repeated at several companies), and writing the page itself. That sequence is the workflow of `ai-readiness`, the "Portfolio AI Readiness" skill in the private-equity plugin of Anthropic's anthropics/financial-services repository on GitHub.